The `last_error` attribute of the `anthropic_telemetry_destination` data source, in Anthropic's Terraform provider, describes the most recent failed delivery to an OpenTelemetry destination, and there are four things it never contains: the endpoint's response body, a header value, a network address and TLS details. The provider's documentation points to the OpenTelemetry export guide for the likely cause of each error.